# Runbook: checking what an API key does before you retire it

Use this procedure in a Claude Console organization with an Admin API credential. It relies on the Usage and Cost Analytics API, which is in beta.

**1. Pull everything the key authenticated.** Filter on `api_key_ids` and group by `actor`, the identity each request is attributed to. In Python:

```python
import anthropic

client = anthropic.Anthropic()

rows = client.beta.organization.analytics.usage.list(
    starting_at="2026-09-01T00:00:00Z",
    ending_at="2026-10-01T00:00:00Z",
    api_key_ids=["apikey_01Rj2N8SVvo6BePZj99NhmiT"],
    group_by=["actor"],
    order_by="requests",
)

for row in rows:
    print(f"{row.group.actor}: {row.usage.requests}")
```

**2. Don't substitute the actor filter.** `actor_ids[]=apikey_...` keeps only requests credited to the key itself. A key whose requests are credited to a person or service account would look unused.

**3. Read the actor's `type`.** Across a whole organization it can name a user, a service account, a federated cloud identity (an AWS or Google Cloud principal, where Claude is accessed through a cloud platform), or an API key; `actor: null` means no identity could be assigned. For the key under review:

- A user or service account points to a personal key or service account key, which acts as its linked identity.
- The key itself points to a legacy workspace key, which has no linked identity.

Either way, `api_key_id` holds the key's ID.

**4. Check the workspace.** A key in the Claude Code workspace may be one Claude Code created when a member signed in with their Claude Console account. That member is the `actor`, as they would be under any sign-in method.

**5. Optionally compare with keyless traffic.** In a query string, adding the empty entry `api_key_ids[]=` includes usage made with no API key.